**Q: Which Amazon Bedrock endpoint do InvokeModel and Converse belong to? I want to call Claude Haiku 4.5 through one of them.**

Both APIs belong to the `bedrock-runtime` endpoint of Amazon Bedrock, and Claude Haiku 4.5 is available there. Anthropic lists "Amazon Bedrock (bedrock-runtime)" as its own platform for this model, separate from the plain "Amazon Bedrock" entry. Requests on `bedrock-runtime` use Bedrock-style model IDs, and the one for Claude Haiku 4.5 is:

```
global.anthropic.claude-haiku-4-5-20251001-v1:0
```

Claude Haiku 4.5 is a legacy model. It is still available, but Anthropic suggests considering a migration to Claude Haiku 5.5, the current Haiku model.